"Get Pro plan" is the button a user taps after choosing a billing period while signing up for Claude Pro on Claude for Android through the "Want more Claude?" card in Settings. The order is to tap "Upgrade," tap "Pro," choose monthly or annual billing, and then tap "Get Pro plan." The payment instructions for the in-app purchase come next.